"Don't hard-code buy-side" is one of the failure-mode rules in the cold-start-interview skill of Anthropic's corporate-legal plugin, published in the claude-for-legal repository. The skill tells Claude that the house practice profile, the config written during setup, captures the house tendency and should be written to be side-agnostic. Whether the user is actually buy-side or sell-side on a given transaction is set per deal, through the `--new-deal` flag.